A poster, a piece of art, a design or another static piece: these are the requests that one skill in the Claude marketplace is meant to handle. The resulting visual art is delivered in .png and .pdf documents and is made using design philosophy, according to the listing. The skill is canvas-design, which the Document Skills plugin includes.